During a recorded conference demo, an engineer from an e-bike repair booking app prints environment variables on the projector, exposing a key the team uses with the Compliance API. A colleague searches recent events, sees nothing from that key, and proposes leaving it alone.

A leaked Compliance Access Key or Admin API key calls for three actions:

1. Delete it at once. Deletion applies from the next request.
2. Audit the Activity Feed, the organization's event record, by passing `activity_types[]=compliance_api_accessed` and keeping activities whose `actor.type` is `api_actor` and whose `actor.api_key_id` matches.
3. Rotate any downstream credentials the key could reach.

The colleague's empty search proves little. Certain Compliance API calls record no activity, successful ones included, so a lack of `compliance_api_accessed` entries is no evidence that the key went unused.